Browsing the cloud storage that her farm cooperative owns, an administrator finds some objects she can open and others she can't. She asks the developer of the Claude-based crop-advisory chatbot whether something is broken, and the developer wonders in turn how much of his own prompt text she can see.

Nothing is broken. When a customer holds their own bucket under Enterprise Frontier Safeguards (EFS) on Claude Platform, the vendor's prompts and instructions in that customer's traffic are stored there encrypted, as Sealed Safety Data, which the customer's team can't read. The team can read two other things in the bucket: Transcripts, which are readable copies of prompts and responses, and Safety Cases. These show part of the vendor's text, so the developer shouldn't treat the encryption of Sealed Safety Data as hiding everything he wrote.